The **Desktop** toggle in **Organization settings > Claude Code** (claude.ai/admin-settings/claude-code) needs to be on for an organization whose developers use the Code tab of Claude Desktop. It deserves a check after the HIPAA configuration is applied to a Claude Enterprise organization, because applying that configuration can turn the Code tab off for the organization. If developers use the Code tab, ask an Owner to make sure the toggle is on.